"Requires `read:plugins`" on an endpoint of the Claude Enterprise Plugins API does not mean that only that scope is accepted. A key holding `read:org_audit` or `read:compliance_org_data` satisfies the requirement as well. Two limits apply to the substitution. Neither alternative grants marketplace validation, the check of marketplace content before it is connected. In addition, `read:compliance_org_data` opens the `GET` endpoints only for as long as the Compliance API is on.